**Five reasons fallback can still end in a refusal**

Fallback retries a refused Claude API request on another model, but a refusal can come back even with it configured. The likely causes, from most common to least:

1. Every model declined.
2. Server-side fallback excludes the refusal category.
3. Default routing (server-side fallback set to `"default"`) has no model for the category.
4. The fallback model couldn't run.
5. The request skipped the fallback.

Identify the cause from the response, then retry on another model yourself, provided the category allows it.